# Briefing for Analysts: The Five Core Questions

When the data-context-extractor skill, from Anthropic's Data Analyst plugin, builds a new data analysis skill for a company, it has Claude interview an analyst after exploring the warehouse schema. The five questions are meant to come conversationally rather than in one batch.

**Entity disambiguation**, which the skill marks as critical. Claude asks what people mean by "user" or "customer". It listens for several entity types (user vs account vs organization), whether they relate 1:1, 1:many or many:many, and which ID fields link them.

**Primary identifiers.** The question is what mainly identifies a customer, user or account, and whether one entity has multiple IDs. Useful answers cover primary keys vs business keys, UUID vs integer IDs, and legacy ID systems.

**Key metrics.** Analysts name the 2-3 metrics people ask about most and explain each calculation. Claude listens for exact formulas, such as ARR = monthly_revenue × 12, the tables and columns feeding each metric, and time period conventions like trailing 7 days or calendar month.

**Data hygiene.** This question concerns what should always be filtered out, such as test data, fraud and internal users. Relevant details are standard WHERE clauses, flag columns (`is_test`, `is_internal`, `is_fraud`) and values to exclude, such as `status = 'deleted'`.

**Common gotchas.** Claude asks which mistakes new analysts typically make, listening for confusing column names, timezone issues, NULL handling quirks, and historical vs current state tables.